Rafael runs a logistics server whose dispatch instructions are generated fresh from the day's routes. The text keeps changing, so he cannot publish fixed checksums for the files.

The MCP Skills extension (`io.modelcontextprotocol/skills`) covers this case. It serves skills, directories with a `SKILL.md` file, and a skill's entry normally carries a manifest of file digests. For generated content without stable digests, the entry uses this value instead:

```json
"resources": "dynamic"
```

Rafael should expect uneven acceptance, because hosts (the applications that load skills) MAY decline these skills. A host that accepts one MUST still verify the `SKILL.md` frontmatter, so the file's frontmatter has to match the entry's. It also MUST NOT treat persisted approval as covering arbitrary future content, so a dispatcher's earlier approval is no blanket permission for whatever the server generates later.